Someone who arrives with a Zoom app idea, or any Zoom integration to work on, needs a first step before product choices are made. In the partner-built Zoom plugin for Claude, found at `partner-built/zoom-plugin` in the anthropics/knowledge-work-plugins repository on GitHub, that first step is the default entry skill. The plugin implements its slash workflows as skills under `skills/`, and the one that opens the process is invoked as `/start` and named `start`.